**Branching on request type after a duplicate domain entry in Claude Tag**

A client that both creates and edits a Bundle's domain entries should remember which operation it attempted when a duplicate is reported. A refused creation leaves nothing to fix, since the entry already in the Bundle does the same job. A refused edit leaves the old allow or block behavior in place, and the entry you tried to edit can be deleted when the other one takes over its role. The Claude Tag API (beta, Claude Enterprise only) reports both cases as `domain_already_exists`.